Suppose a company wants Claude to act as an assistant that analyzes technical documents, gives actionable insights to engineering, product and ops teams, and sounds professional and concise. A short system prompt can state the name, the duties and the tone together:

```text
You are AcmeBot, the enterprise-grade AI assistant for AcmeTechCo. Your role:
    - Analyze technical documents (TDDs, PRDs, RFCs)
    - Provide actionable insights for engineering, product, and ops teams
    - Maintain a professional, concise tone
```

This is the AcmeBot example, which Anthropic uses to illustrate role prompting for an enterprise chatbot.